**Claude Code and Claude Desktop on Google Cloud**

Claude Code and Claude Desktop can reach Claude through a company's own Google Cloud project when that company buys Claude through Google Cloud. In this arrangement each user signs in with Google Cloud credentials, so an Anthropic API key is not needed. Google Cloud bills the usage. Google Cloud sells Claude as two services, Google managed and Anthropic managed, and they are set up differently, so it helps to confirm which one the company has before configuring either app.